"View and manage all sub accounts' Zoom Phone information" is the description given to the classic Zoom OAuth scope `phone:master`. That wording appears in a listing of Zoom's classic scopes and the APIs tied to each one, drawn from developers.zoom.us/docs/integrations/oauth-scopes/. The listing ships with the partner-built Zoom plugin for Claude in Anthropic's knowledge-work-plugins repository on GitHub, at the path `skills/oauth/references/classic-scopes.md`.